**Question:** Someone accidentally pushed our MCP tunnel's `data/` directory to a repo that other teams can read. Nothing looks abused. Do I just rotate a token?

**Answer:** Treat it as a full compromise. In Claude Enterprise, the compromise response, which shuts the MCP tunnel down and replaces it, applies when any of these could have been exposed:

- the private key of your certificate authority (CA) or of the server certificate
- the `mcp-tunnel` Secret or the `data/` directory, either of which can hold that key
- a connect token and a setup token, both of them

The test is whether exposure was possible, so a lack of visible abuse doesn't change it. Your `data/` directory is on the list.